**The script's counter says there is room**

A wedding planning marketplace adds an access rule each time a venue joins, so that Claude can read the venue's site. Its database records 430 rules created so far, yet the next addition is rejected.

The counter tracks only what the script itself added. These rules are domain entries in a Claude Tag Bundle, created with `POST /domains` in the Claude Tag API (beta, Claude Enterprise organizations only). A Bundle accepts entries until it holds 500, and entries that people added count toward that total. A request to add another returns `400` with `domain_limit_exceeded`.

For a true count, the script can page through `GET /domains`, which returns the Bundle's entries as a paginated list. `DELETE /domains/{domain_id}` removes an entry that is no longer needed, unless its `read_only` is `true`, in which case the delete returns `400` with `domain_read_only`.